With Sign in with Claude, a beta service on Claude Platform, a developer's application accepts a person's Claude account as a login. Claude users can sign up or sign in from the developer's connector in Claude, or from the developer's own app or website. What reaches the developer is the name and email address that the user approves. The user's Claude credentials are never handed to the developer.